**First turn in cloud sessions no longer waits for synced plugins' stdio servers**

In a Claude Code cloud session, the opening turn of a new conversation used to wait for local MCP servers, those using stdio, that belong to plugins synced from claude.ai. Version 2.1.304 removed that wait. One case is excluded: the first turn still waits when a server carries the following setting.

```
alwaysLoad: true
```